**Every minute spent rescuing files is a minute the code runs**

Code in a suspect sandbox on self-hosted Claude Managed Agents stays active while an administrator pulls data out of it. Skipping the rescue carries its own risk, since stopping the sandbox of an ended session can remove that session's files. The choice to make up front is therefore whether to copy the session's files before the manual stop. Expect one further loss from the stop procedure: memory edits still waiting for upload by the worker are gone.